**Comparison: address formats by network in the TRES wallet upload skill**

The TRES Finance plugin for Claude Code includes tres-wallets-upload, a skill that has Claude check each wallet address against a rule for its network before uploading to Tres Finance. The rules cover on-chain wallets only, and exchanges skip them.

| Network | Prefix or alphabet | Length or regex |
|---|---|---|
| ETHEREUM, BNB, POLYGON, AVALANCHE_*, ARBITRUM, OPTIMISM, BASE, FANTOM, MOONBEAM, other EVM chains | `0x`, hex | `^0x[0-9a-fA-F]{40}$` |
| SUI, APTOS | `0x`, hex | `^0x[0-9a-fA-F]{62,64}$` |
| BITCOIN | P2PKH `1...`, P2SH `3...` or Bech32 `bc1...` | 25–62 characters |
| SOLANA | Base58 | 32–44 characters, `^[1-9A-HJ-NP-Za-km-z]{32,44}$` |
| TRON | `T` | `^T[1-9A-HJ-NP-Za-km-z]{33}$` |
| TEZOS | `tz1`, `tz2`, `tz3` | `^tz[123][1-9A-HJ-NP-Za-km-z]{33}$` |
| STELLAR | `G` | 56 characters |
| RIPPLE | `r` | 25–34 characters |
| CARDANO | `addr1` | more than 50 characters |
| NEAR | ends in `.near`, or hex | 64 characters for the hex form |
| TON | `EQ` or `UQ` | 48 characters |
| ALGORAND | uppercase Base32 | 58 characters |

The two `0x` families differ only in how many hex digits follow the prefix: exactly 40 for EVM chains, and 62 to 64 for SUI and APTOS. STELLAR, TON and ALGORAND each have one fixed length, while BITCOIN, SOLANA and RIPPLE allow a range and CARDANO has only a lower bound. NEAR's rule is met either by a suffix or by a hex string.

Two further checks accompany the format rules. Claude flags obvious mismatches between address and network, for example a `0x...` address listed under SOLANA or a Bitcoin address under ETHEREUM. Rows that share both `identifier` (address) and `parentPlatform` (network) are within-batch duplicates, and both are marked as errors.